**Which agents actually do the work inside a dynamic workflow run?**

*I turned on dynamic workflows for my Claude Managed Agents agent but never defined any workers. Who runs the tasks?*

With dynamic workflows in Claude Managed Agents (beta), your agent writes a workflow and starts a run to handle work with many pieces. Each thread of that run executes one of two kinds of agent: one that you listed in `workflows.predefined_agents`, or one that the workflow defines for itself. Since you supplied no list, the workflow defines every agent that it runs, so missing workers are no obstacle. You don't create the threads either. A thread is a context-isolated event stream within the session, and the server creates session threads for the run as the workflow needs them.